**Events for organization-level Mobile app restriction changes**

Mobile app restriction changes made at the organization level are recorded on Enterprise plans. Audit logs use four events: `org_public_mobile_apps_enabled`, `org_public_mobile_apps_disabled`, `org_managed_mobile_apps_enabled`, and `org_managed_mobile_apps_disabled`. The Compliance API records them as `claude_organization_settings_updated`. Individual blocked attempts to use a Claude Mobile app with a work account aren't logged.